An envelope from a state agency lands on a paralegal's desk, asking questions about the company's sales practices. She needs to log how this dispute reached the legal department. In the litigation-legal plugin from anthropics/claude-for-legal, the `/matter-intake` skill has a source step that asks how the matter arrived and records one of six values:

`demand-letter | complaint-served | subpoena | regulator-inquiry | internal-report | pre-suit-threat`

Her agency letter is a `regulator-inquiry`. The step also invites the user to supply the initiating document, with this prompt: "If you have the initiating document (complaint, demand, subpoena), attach or share the path. It sharpens the intake." She can attach the letter itself or give the path to the file where it is saved.